Traffic between the Claude Code CLI and VS Code travels over unencrypted `ws://`, and encrypting it would gain nothing. The socket is loopback-only, on `127.0.0.1`, so a process that could capture the traffic could equally read the auth token stored in the lock file, with or without TLS. The port can't be set by the user; it is picked at random between 10000 and 65535. This listener is the `ide` MCP server run by the Claude Code VS Code extension.